**Signing a Bedrock path that contains a colon**

Some Claude model IDs on Amazon Bedrock end in `:0`, such as `global.anthropic.claude-haiku-4-5-20251001-v1:0` for Claude Haiku 4.5, while others, such as `global.anthropic.claude-opus-5-6` for Claude Opus 5.6, have no colon. Because a cURL request puts the ID in the `bedrock-runtime` URL, the AWS SigV4 signature that the `--aws-sigv4` option produces has to handle that character. For an ID with a colon, correct signing of the path comes with cURL 8.9.0 or later.